**Creating a profile and sending a message authenticate differently**

An app on Microsoft Foundry that onboards an end customer and then calls Claude for them authenticates in two ways. The message to Claude uses the app's Foundry credentials, as before. Creating the customer's user profile, which attributes requests to that customer, happens in an Anthropic organization on a different platform, usually the Claude API, using that organization's credentials. Those are only for managing user profiles. Amazon Bedrock and Claude Models on Google Cloud (Google managed) split credentials the same way.